Priya maintains a Claude Code plugin whose hook runs a bundled lint script. She typed in her own home-directory path, so the hook breaks on every teammate's laptop.

Claude Code's plugin path variables remove the hard-coded path. In a plugin's hook commands, a `${...}` reference resolves anywhere in `command` and `args`. `${CLAUDE_PLUGIN_ROOT}` becomes the absolute path of the plugin's installed version, `${CLAUDE_PLUGIN_DATA}` becomes a directory kept across plugin updates, and `${CLAUDE_PROJECT_DIR}` becomes the project root.

Her script can also read these values itself, because the hook process receives `CLAUDE_PLUGIN_ROOT`, `CLAUDE_PLUGIN_DATA`, and `CLAUDE_PROJECT_DIR` in its environment. It also receives `CLAUDE_PLUGIN_OPTION_<KEY>` for each `userConfig` option, the values Claude Code prompts the user for, with the key uppercased. An option named `api_token` arrives as `$CLAUDE_PLUGIN_OPTION_API_TOKEN`.